`--base-dir` and `--hooks-dir` are folder options of Claude Code's self-hosted runner, and both received breaking changes in Claude Code 2.1.345. On macOS and Linux, other sandboxed sessions can edit a runner's `--base-dir` only if they start in that folder or allow it in user or managed settings. For runners that use `--hooks-dir`, the runner itself or a session can fail to start if the folder hangs or errors for 60 seconds.